**Does destroying an imported Claude Tag channel just undo what Terraform did?**

An admin set up our Slack channel in Claude Tag long before we imported it. My understanding is that Terraform only tears down what it created, so destroying the resource should be harmless.

**Answer:** That belief will cost you data. Destroying an `anthropic_beta_claude_tag_slack_channel` resource removes the channel from Claude Tag regardless of who set it up. The removal deletes the channel's settings, sessions, memory, and other Claude Tag data, and nothing can reverse it.

When the goal is only to end Terraform's management, replace the resource block with a `removed` block that sets `destroy = false` in `lifecycle`; the channel then stays in Claude Tag. The Claude Tag API behind these resources is a beta for Claude Enterprise organizations only.